A trademark triage memo that ends in recommended next steps, plus a non-lawyer gate when the user is not a lawyer, is the final product of a sequence of steps. First the practice profile is read; then intake covers mark, goods/services, classes, jurisdictions and visual/stylization. A knockout check for intrinsic bars follows, then a search for similar marks and a review of likelihood-of-confusion factors. The memo carries the work-product header for the user's role. This is the workflow of `clearance`, a skill in the `ip-legal` plugin of Anthropic's anthropics/claude-for-legal repository.